Prefilled assistant messages and `budget_tokens` are both worth spotting in a codebase that is headed for a newer Claude model. A prefill pattern, meaning an assistant turn that the code begins on Claude's behalf, can become structured outputs where that applies. The configuration `thinking: {type: "enabled", budget_tokens: N}` counts among the breaking parameter changes and turns into `thinking: {type: "adaptive"}`. The `claude-api` Agent Skill makes both conversions through `/claude-api migrate`.